**Q: The brief found that an account's titling doesn't match my client's estate plan. It'll tell me whether that's a legal problem and how to fix it, won't it?**

It won't. Legal advice and legal conclusions are out of scope for the estate-and-tax-brief skill in Anthropic's Claude for Financial Advisors plugin. The skill's job is to flag discrepancies between what the estate documents intend and what the accounts show, so that you, and where appropriate the household's estate attorney, can evaluate them. Claude is told never to state that a mismatch is legally deficient and never to recommend a specific fix. What a flagged mismatch carries in place of a fix is a recommendation to involve the estate attorney before advising the client on next steps.